Giving chat users something to read while Claude reasons is a natural goal, and a readable summary of the thinking is the output meant for it. There is a catch: some models send that summary only at the end of thinking, which leaves the wait just as empty as before. The summary is requested through the `display` field of the Claude API thinking configuration, whose values and defaults differ by model, so its timing should be tested on the model in use.